Every record that a fishing tackle shop's lookup function returns has a sentence glued to its end: "now consider this carefully." The developer added it so the assistant would pause between a lure's stock level and its vendor's delivery time, but it clutters the data.

Anthropic's inventory agent puts that instruction in the `system` prompt of the Claude API request instead, and sends it with every request next to adaptive thinking:

```python
SYSTEM = (
    "After each tool result, reflect on what it shows and "
    "plan your next step before you act."
)

response = client.messages.create(
    model="claude-opus-5-6",
    max_tokens=16000,
    thinking={"type": "adaptive", "display": "summarized"},
    system=SYSTEM,
    tools=[get_record],
    messages=messages,
)
```

In this Python code, `get_record` defines the lookup tool, whose results can now be plain records. The prompt asks for reflection, yet `claude-opus-5-6` can still omit a thinking block when the next step is obvious.